# Design note: hosting and configuring organization design systems in Claude Desktop on 3P

Rolling out a design system (a folder of brand files that Claude uses for designs and decks) to an organization on Claude Desktop on third-party (3P) involves two choices: where the plugin marketplace lives, and where the settings are entered.

## Where the marketplace lives

| Host | Condition |
| - | - |
| Git repository | `ref` is a full 40-character commit, not a branch or tag |
| File served from the inference gateway or bootstrap server | An option for organizations that don't use Git |
| File on another web server | Claude Desktop 6.6395.0 or later, with `manifestSha256` in the marketplace's entry and `sha256` for the plugin's archive in marketplace.json |

## Where the settings go

Either route needs two settings: the marketplace, and the plugins that count as design systems.

In the Enterprise Admin Console, the marketplace is added under **Organization settings > Desktop 3P > Plugins**, with the commit in **Ref**. The plugins go in the **Design systems** row under **Organization settings > Desktop 3P > Capabilities**. Clicking **Save changes** finishes the setup.

In MDM or on a bootstrap server, `allowedPluginMarketplaces` holds the marketplace and `artifactsDesignSystemPlugins` holds the plugins:

```json
{
  "allowedPluginMarketplaces": [
    {
      "source": "github",
      "repo": "acme/brands",
      "ref": "3f9c1a7be04d52816f0c9d3e8a7b64125de0f983",
      "credentialKind": "userGit"
    }
  ],
  "artifactsDesignSystemPlugins": [
    "acme-design-system@acme-brands"
  ]
}
```

An MDM profile differs in one way: each of the two lists is written as a string.